**The `session` object in Retrieve remote session messages**

`session` is the part of the response from the Compliance API endpoint `GET /v1/compliance/apps/sessions/remote/{claude_remote_session_id}/messages` that holds the remote session's metadata. It sits next to `data`, the paginated array of transcript messages. Two of its fields, `session.user.email_address` and `session.started_by_user`, are always null on this endpoint. Their values have to be read from the endpoint that lists remote sessions.